**Q: Found an old snippet in our repo with `thinking.type` set to "enabled" plus `budget_tokens`. It runs on Claude Sonnet 4.6 today. Safe to copy into a new Claude Fable 5.2 service?**

Don't copy it. That pair of settings is extended thinking, the manual mode from earlier models. It is deprecated on Claude Sonnet 4.6 and Claude Opus 4.6, and later models, Claude Fable 5.2 included, do not accept it.

The latest models use adaptive thinking instead: the model decides how much to think, and you steer that with effort. On Claude Fable 5.2, Claude Opus 5.6 and Claude Sonnet 5.6, adaptive thinking is always on, so there is nothing to switch on. Remove the manual budget and set effort if you want a level other than the default.